**Q: What does a proper budget approval look like in the ad-manager skill?**

The gotchas file for the ad-manager skill in Anthropic's Small Business plugin gives this block as its "good" example, with sample dollar figures:

```
Change:      Reduce "Retargeting — All Visitors" daily budget
Costs today: USD 1,200 a month (USD 40/day)
After:       USD 840 a month (USD 28/day)
Net:         Saves USD 360 a month. Expect roughly 4 fewer leads a month.
Reversible:  Yes, immediately
Proceed?
```

Change names what is being altered. Costs today and After each show both monthly and daily spend. Net covers the savings together with the expected effect on leads, and Reversible says whether the change can be undone. The block closes by asking the owner for a yes.